**The Claude cost report says we spent about a hundred times more than I expected. I assumed `amount` was dollars. Is the endpoint wrong?**

The unit is the likely cause. In the Usage and Cost Analytics API, `GET /v1/organizations/analytics/cost` returns `amount` in cents, not dollars. An amount of 25000 means $250, so divide by 100 before showing a dollar figure or comparing the total with a monthly bill. The same unit carries into any rate you derive. When you divide a cost amount by the matching token count from `GET /v1/organizations/analytics/usage`, the result is cents per token, and it needs the same conversion before you set it beside a price quoted in dollars.